# Decision Guide: Which Error Code Should an MCP Events Server Return?

This guide follows the MCP Events extension proposal (SEP-3415, created 2026-10-05, status Final), which records the accepted design. Match the failure to a question.

**Is the request statically invalid?** Return the standard JSON-RPC `InvalidParams` (`-32602`). It covers arguments that do not match the event's `inputSchema`, a callback `delivery.url` that is malformed or not `https`, and a `delivery.secret` that is not a valid `whsec_` value.

**Does it refer to something that does not exist?** Return `NotFound` (`-32023`) for an unknown event name, or when no subscription matches the key on `events/unsubscribe`. You MAY add `data.kind` as `"event"` or `"subscription"`.

**Is the caller disallowed?** Return `Forbidden` (`-32024`) when the authenticated principal is not permitted for this combination of event and arguments, or has had access revoked.

**Was a server limit or quota reached?** Return `ResourceExhausted` (`-32025`), name the limit in `data.limit`, and optionally give the ceiling in `data.max`.

**Is it well-formed but asking for something not supported here?** Return `Unsupported` (`-32026`) and identify the option in `data`. For a delivery mode that the event type does not offer:

```json
{ "feature": "deliveryMode", "value": "push" }
```

**Did the client's callback endpoint fail verification or prove unreachable?** Return `CallbackEndpointError` (`-32027`), in webhook mode only. Set `data.reason` to `connection_refused`, `timeout`, `tls_error`, `http_4xx`, `http_5xx` or `challenge_failed`, which are the `lastError` categories.

All codes here except `InvalidParams` were new in the proposal. They are general-purpose, carry their specifics in typed `data`, and SHOULD be reused by future SEPs in place of overlapping codes. The numbers `-32023` to `-32027` were provisional until acceptance and assumed that only `-32020` to `-32022` had been allocated, so confirm them against the current specification.